Some work arrives as an ongoing series of related pieces and not as one task, and it helps to know at a glance what is done and what is waiting on you. In Claude Code, the feature suited to this is a project, which the Claude mobile app for iOS and Android can open. Inside a project you hold a conversation with Claude while it coordinates several threads in parallel and reports on them.